**Q: With an interactive connector open, can I just tell Claude what to change? And can it do anything the tool can do?**

Yes to the first, no to the second. To modify something, refine a result or navigate to a different context, type your request in the conversation input. Claude can interpret it and update the connector's interface accordingly.

Claude's reach is limited to the actions that the connector's developer has made available. A capability that exists in the tool but wasn't exposed through the connector is not something Claude can perform there. Approval doesn't change for interactive connectors either: you approve these actions the same way you approve the actions of any connector in Claude.